Built JavaScript and source code live in separate folders in a Node/TypeScript MCP (Model Context Protocol) server laid out as Anthropic prescribes. The built files sit in `dist/`, with `dist/index.js` as their entry point, while the source is under `src/`. Beside those two folders, the `{service}-mcp-server/` root holds `package.json`, `tsconfig.json` and `README.md`. The layout is defined in the mcp-builder skill's Node/TypeScript guide in the `anthropics/skills` repository, a guide for projects already on v1 of the SDK.